**Outcome first and then the bug report, or the other way around? Claude Managed Agents.**

Bug report first. This question only arises for a generally worded outcome, one like "fixes the reported bug" that cannot be acted on without its input. For that case in the Managed Agents beta, build one `initial_events` array (the events passed when the session is created) with two entries in this order:

1. The `user.message` carrying the bug report.
2. The `user.define_outcome` carrying the `description` and the required `rubric`.

Both belong in that same array. If your `description` spells out the task by itself, skip the `user.message` altogether, because the agent begins working on receipt of the outcome and needs no separate kickoff.